In October 2026, a brewery-supply wholesaler opens its first Google Cloud Vertex AI project for Claude and moves its ordering assistant there. The assistant runs Claude Haiku 5.5 and trims old tool results. It gets 400s that the contractor's older project rarely showed.

Trimming edits the history, so later `thinking` blocks fail the preserved-thinking check, which requires the `system` prompt, `tools` and earlier messages to match what produced each block. On Amazon Bedrock and Vertex AI, for Claude Fable 5.1, Claude Opus 5.5, Claude Sonnet 5.5 and Claude Haiku 5.5 with `prefix_mismatch_behavior` unset, the 400 applies to accounts and projects that first used Claude there on or after August 31, 2026. The wholesaler's project falls in that group. The contractor's earlier project is not exempt: accounts and projects that started before that date might or might not get the error.